Zoom WebSocket event subscriptions, the settings in a Zoom Marketplace app that determine which events it receives, are not fixed once saved. The WebSockets event reference of the Zoom plugin for Claude notes: "You can modify subscriptions at any time. Changes take effect immediately." The subscriptions are configured under **Feature** → **Event Subscriptions**.